Some educators want to go beyond building their own AI fluency and lead their peers through the learning. For them, the material of AI Fluency for pK–12 Educators was adapted into a train-the-trainer format, in which the learner prepares to facilitate for other educators. The adapted version is on Claude Academy under the name AI Fluency for pK-12 Train the Trainer.